Sending a refused Claude API request to a different model may take more than swapping the model name, since the request itself can need adjusting for the model that takes over. A retry written in application code, for example, should keep the fast mode `speed` field only where you have fast mode on the new model, and deleting `speed` makes the retry run at standard speed. Anthropic documents what to change for these substitute models, known as fallback models, in its "Fallback models" reference for Claude Platform.